**What `disable-model-invocation: false` means**

With `disable-model-invocation` at false, its default, a Claude Code slash command can be started in two ways. The command is available to the SlashCommand tool, so Claude can invoke it programmatically, and it also remains available for manual invocation by the user. The plugin-dev frontmatter reference describes this as the default behavior, so it applies to a command whose YAML frontmatter never mentions the field, such as this one:

```markdown
---
description: Review code for issues
---

Review this code for common issues and suggest improvements.
```